# One Python helper for both Claude Platform OAuth grants

The token endpoint of Claude Platform OAuth, `https://auth.claude.com/v1/oauth/token`, serves two grant types. This plain Python builds the body for each. Claude Platform OAuth is a Beta Service: parameters can change, and it might not be suitable for production use.

```python
TOKEN_URL = "https://auth.claude.com/v1/oauth/token"

def client_auth(client_id, assertion):
    return {
        "client_id": client_id,
        "client_assertion_type": "urn:ietf:params:oauth:client-assertion-type:jwt-bearer",
        "client_assertion": assertion,
    }

def exchange_body(auth, code, redirect_uri, code_verifier):
    return {**auth,
            "grant_type": "authorization_code",
            "code": code,
            "redirect_uri": redirect_uri,
            "code_verifier": code_verifier}

def refresh_body(auth, refresh_token):
    return {**auth,
            "grant_type": "refresh_token",
            "refresh_token": refresh_token}
```

Both bodies start from client authentication. The client assertion is a JWT that your identity provider issues and signs. A confidential client can send `client_secret` in place of the two assertion parameters.

`exchange_body` adds the code from the callback, the PKCE `code_verifier`, and the very `redirect_uri` that the authorization request used.

`refresh_body` adds only the refresh token. It has no `scope` argument on purpose, because a refresh of a `billing:attribution` connection must not send one.

Scopes are chosen earlier, in the authorization request. `billing:attribution` lets the app bill a customer's Claude organization for the Claude API requests that the customer directs it to make. It can go alone or with `offline_access`, which also gives the app a refresh token. On a billing connection, `offline_access` is never sent without `billing:attribution`. An app whose customer didn't approve `offline_access` has nothing to pass to `refresh_body`.

When handling either response, don't compare its `scope` field with what you requested. On a billing connection that field is always `workspace:inference`.